Priya runs support for a small online shop, and most of her morning goes to three kinds of requests: finding a customer's contact details, checking where an order stands, and stopping an order someone no longer wants. She asks the shop's one developer whether a chatbot could take these over.

The Claude Cookbook recipe "Creating a customer service agent with client-side tools", published April 3, 2024, matches that workload. It builds a chatbot in Python on the Claude API. Client-side tools are functions that the developer defines and runs, and that Claude can ask to call. The recipe has three:

- `get_customer_info` looks up customer information.
- `get_order_details` retrieves the details of an order.
- `cancel_order` cancels an order on the customer's behalf.

The recipe's data is synthetic, so Priya's developer still has to connect the functions to the shop's real customer database and order management system.